The instruction source list in the Claude Tag API names the levels that contribute to a channel's or workspace's `instructions`. It shows whose text comes first, but not where one level's text ends. Getting a single level's own text means reading that level's stored values, which a `GET` returns when `include_inherited` is `false`. For the text in the organization's Slack defaults, look in claude.ai. The API is a beta limited to Claude Enterprise organizations.